`chatSessionRetentionDays` and `taskSessionRetentionDays` delete inactive chats and tasks in Claude Desktop's third-party mode, and they can act quickly: deletion can start soon after the app gets the period. Pinning gives no protection, because pinned sessions go too. Opening a session or a project counts as use, except in older versions of the app. Both keys take a number of days from 1 to 3,650 and exist since version 1.52386.0.